**Dreams and Claude Opus 5**

Dreams is a Claude Platform feature that was in research preview when its list of supported models grew on August 1, 2026. The addition on that date was Claude Opus 5, whose model ID is `claude-opus-5`. The model itself had launched on July 24, 2026, so Dreams support arrived about a week after the launch.